A reviewer at a property-management firm messages the backend developer: she can't find a readable version of the maintenance-request summaries that Claude produced overnight. The developer remembers moving that job to bulk submission the week before.

The workspace is on Enterprise Frontier Safeguards (EFS), the beta offering that pairs customer-owned storage with review by the organization's own people. Under EFS, a Transcript is the readable copy of a prompt and response. Batch API requests have no Transcript, so the firm's team can't review them. Batches also aren't eligible for Zero Data Retention (ZDR), since Anthropic stores their prompts and responses outside the customer's bucket for up to 29 days, and some organizations can't use the Batch API in an EFS workspace at all.

The developer can move the job off the Batch API by sending each summary request individually through the Messages API.